A bakery chain has three sites with three different network setups, and one developer must write the rule requests that let Claude reach the oven-scheduling tools from each of them.

Rules for an MCP tunnel in Claude Enterprise depend on how each network filters traffic:

- **By hostname:** allow the hostnames that the deployment uses. Anthropic gives notice before it adds one.
- **By wildcard:** `*.relay.anthropic.com` can replace the tunnel client's two hostnames, `elm.relay.anthropic.com` and `maple.relay.anthropic.com`.
- **By IP address:** for the connections to Anthropic, allow outbound TCP 443 to the ranges that Anthropic's IP addresses page lists as inbound.
- **Through a forward proxy:** set one up for the tunnel. Only the stack's connections to Anthropic use it.

The developer asks each site which method applies and files the matching request. None of the sites needs an inbound rule.